**Decision guide: generated or hand-written tool schemas in the Claude SDKs**

A user-defined tool for the Claude API requires a name, a description and a JSON Schema for its inputs. Whether you write that schema yourself depends on your language and on whether you use the Tool Runner, a beta feature of the SDKs.

*You use the Tool Runner (beta) in Python, TypeScript, Java, Go or Ruby.* The schema is generated automatically from code you write in that language:

| Language | Schema is generated from |
|---|---|
| Python | function signatures |
| TypeScript | Zod schemas |
| Java | annotated classes |
| Go | `jsonschema` struct tags |
| Ruby | `BaseTool` subclasses |

*You use PHP's `BetaRunnableTool`.* Write the schema by hand. This class wraps a run closure around a schema that you supply, and it does not generate one.

*You take the manual approach to tool use.* Write the raw JSON definition yourself.

*Your SDK has no tool runner support.* The raw JSON format is again the one to use.

In the three hand-written cases the definition has the fields `name`, `description` and `input_schema`:

```json
{
  "name": "get_weather",
  "description": "Get current weather for a location",
  "input_schema": {
    "type": "object",
    "properties": {
      "location": {"type": "string", "description": "City and state, e.g., San Francisco, CA"},
      "unit": {"type": "string", "enum": ["celsius", "fahrenheit"], "description": "Temperature unit"}
    },
    "required": ["location"]
  }
}
```

A Python developer using the Tool Runner would express a weather tool as a function and let its signature produce the schema. A PHP developer using `BetaRunnableTool` would write the schema out and pair it with the closure that runs the tool.